A nonprofit's only technical volunteer, Amara, has a new project defined and now faces questions she has been putting off. Should the app run in a container? Which host should it live on? Who has the logins?

Those questions belong to `aqua-deploy` in the Aqua plugin, which is listed in the Claude marketplace. It is stage 2 of AQUA (AI-powered Quality & Unified Application Engineering) and covers containerization and deployment setup. The stage decides whether the app runs in Docker, and it decides where and how the app will be hosted. It also collects access to the hosting accounts, so Amara should expect that access to come up at this point in the workflow. For a project that already has code, `aqua-adapt` takes the place of this stage, along with Discover and Init.